Step 9 (Hand off) of subpoena-triage, a skill in Anthropic's claude-for-legal litigation-legal plugin, puts a gate before any substantive response to a subpoena: serving objections, producing documents, appearing for deposition or filing a motion to quash. The skill tells Claude to read `## Who's using this` in the plugin's CLAUDE.md. If the role is Non-lawyer, Claude is to ask whether an attorney has reviewed the matter and not proceed without an explicit yes. Triage, scoping and internal calendaring do not require the gate.